**Ending a Claude response at a chosen string**

A developer who wants a Claude API response to finish the instant a certain piece of text is generated can name that text in the request. Such a string is called a stop sequence. The request carries these strings as a list, under the parameter `stop_sequences`. In Python, with `client` and a `params` dictionary of request parameters already set up, it looks like this:

````python
params["stop_sequences"] = ["```"]
message = client.messages.create(**params)
````